A logistics company runs a dispatch agent that books freight pickups through custom tools. The client was written to wait until the session went idle, read the list of pending calls, and run them all. After the team let the agent keep working during slow calls, some pickups were booked twice and others sat unbooked.

That client needs an update for async tools in Claude Managed Agents (beta, header `managed-agents-2026-04-01`), the session setting that lets the agent work and respond while its tool calls run. The client should act on each call's own event, such as `agent.custom_tool_use`, instead of running whatever a `session.status_idle` event lists. An idle event might never come while other work continues. When idle events do come, several of them can list the same call, which explains the double bookings. The client must run each call only once, for example by recording the ID of every call that it starts.